A two-person ad agency has two deliveries due on Friday: a selfie-style vertical clip for a snack brand and a restrained brand film for a furniture maker. The on-screen words need to look very different in each.

`quickdesign video subtitle` in the QuickDesign CLI has a preset, a baseline caption style, for each case. The `tiktok` preset is bold white Montserrat at size 100 with a purple highlight, bottom position and 1 word per line. It is meant for UGC (user-generated content) creator videos and vertical reels. The `minimal` preset is normal-weight white Inter at size 60 with no highlight, 8 words per line and animation off, meant for editorial, brand and professional ads.

```bash
quickdesign video subtitle ./final.mp4 --style minimal -o ./final-subbed.mp4 --wait
```

The agency runs that for the furniture film and passes `--style tiktok` for the snack clip.